SEP-2577, titled "Deprecate Roots, Sampling, and Logging", is a Standards Track proposal for the Model Context Protocol (MCP). Kurtis Van Gent authored and sponsored it, it was created on 2026-04-14, and its status is Final. Having reached that status, the SEP is kept as a historical record of the design as it was accepted. Protocol changes made after finalization do not appear in it, so the authoritative requirements are those in the current MCP specification and its changelog.